**Q: I assumed the Claude Academy course for pK–12 teachers skips the question of what AI can and can't do. Do I need to look elsewhere for that?**

That assumption is mistaken. "AI Fluency for pK–12 Educators" on Claude Academy has a part named "How AI works", and the lesson inside it is "AI capabilities and limitations". You reach that lesson right after "Explore!", which is lesson 4 of 10 and the final lesson of the "Introduction and AI Fluency framework" part. In the course outline, "How AI works" sits between that introductory part and the part called "Using AI responsibly". To go straight to the topic, look under "How AI works" in the outline and open "AI capabilities and limitations".